**Per-message effort versus a new top-level value**

Per-message effort and the top-level `output_config.effort` field are the two mechanisms for running later turns of a Claude Messages API conversation at another effort level. They differ in what happens to the prompt cache, which holds prefixes from earlier turns:

- A per-message change leaves the prompt cache intact, on models that support it.
- A different top-level value on the next request can invalidate the cache, either entirely or in part.

Claude Sonnet 5.5 offers the per-message option on supported platforms, though not while `thinking` is set to `{"type": "between_tools"}`.